**Troubleshooting `thinking_tokens` in the TypeScript Agent SDK**

These entries concern `output_tokens_details`, a field on the TypeScript Agent SDK's `Usage` type that breaks billed output down by category. It requires TypeScript SDK v0.3.228 or later, the release that bundles Claude Code v2.1.228. At present it carries a single number, `thinking_tokens`, which counts output tokens produced as internal reasoning, including the delimiters of thinking blocks.

**The count on streamed assistant messages looks meaningless.**
On those messages the breakdown is a placeholder from `message_start` and holds no real count. `output_tokens` has the same limitation there. Read both from the `usage` of the result message.

**The result message shows `thinking_tokens: 0`.**
A zero appears when the model or provider reports no breakdown, so on its own it does not prove that no reasoning took place.

**Reading `output_tokens_details.thinking_tokens` throws on some messages.**
Claude Code synthesizes certain assistant messages itself, API-error messages among them, and on those `output_tokens_details` is `null`. Guard the access:

```typescript
function thinking(usage: Usage): number | undefined {
  return usage.output_tokens_details?.thinking_tokens;
}
```

**The count seems too large for the thinking text that came back.**
The figure covers the raw reasoning the model produced, and that can run longer than the thinking text in the response body. The API obtains the number by re-tokenizing the raw text, so it may also be a few tokens away from the model's exact generation count.

**A billing calculation uses the breakdown.**
Switch it to `output_tokens`, the authoritative total. The breakdown exists for observability, and `output_tokens - thinking_tokens` gives only an approximation of non-reasoning output.